Once a session exists in the Claude Managed Agents beta, getting the agent to do something, such as listing the files in its working directory, means delivering the instruction as an event. The instruction goes in a text block, the block goes in the `content` of a `user.message` event, and Python code passes that event with the session's ID to `client.beta.sessions.events.send`:

```python
client.beta.sessions.events.send(
    session.id,
    events=[{"type": "user.message", "content": [{"type": "text", "text": "List the files in the working directory."}]}],
)
```